**Prompt caching in the Anthropic PHP SDK**

Prompt caching lets repeated Claude API requests reuse content such as a long system prompt. A `cacheControl` marker tells the API where to cache. In PHP, the `system:` argument accepts an array of text blocks, and the marker belongs on the last of them. The idiomatic style is array-shape syntax with camelCase keys, which is why the key reads `cacheControl`.

```php
$message = $client->messages->create(
    model: 'claude-opus-5-6',
    maxTokens: 16000,
    system: [
        ['type' => 'text', 'text' => $longSystemPrompt, 'cacheControl' => ['type' => 'ephemeral']],
    ],
    messages: [['role' => 'user', 'content' => 'Summarize the key points']],
);
```

The marker can also carry a time to live (TTL). A one-hour TTL is requested by adding a `ttl` key to it:

```php
'cacheControl' => ['type' => 'ephemeral', 'ttl' => '1h']
```

Placing the marker by hand is one of two options. `$client->messages->create(...)` also takes a top-level `cacheControl:` argument, which puts the marker on the last cacheable block automatically. The block-level key suits a request where you want to pick the position, such as the end of the system prompt; the top-level argument leaves that placement to be worked out for you.

Whichever form you use, the response's usage object shows the result. Inspect `$message->usage->cacheCreationInputTokens` and `$message->usage->cacheReadInputTokens` to verify that requests are hitting the cache.